**Q: I attach the same style guide to every new Claude chat and I'm tired of it. Inside a project, do I still have to upload it each time?**

No. Upload the style guide once to the project's knowledge base, the collection of documents that belongs to a Claude project. Claude references those documents across all chats in that project, so re-uploading the same files is unnecessary.

Every conversation you start within the project automatically has access to the knowledge base. Each one also follows the project instructions, which are the standing directions you write for how Claude should behave there. The condition is that the chat takes place inside the project, so open the project and start the conversation from there.